**Q: Curious about MCP's design. Tools seem to live on servers, but has anyone floated flipping it so a server calls tools that the client offers?**

SEP-1577 (Sampling With Tools, created 2025-09-30) raised this as a possible follow-up outside its scope. Model Context Protocol servers would list and call tools exposed by clients. A client could then forward other servers' tools, maybe with namespacing for aggregation, and the server could call them in its tool loop.

Client and server semantics would lose weight in favor of a more peer-to-peer relationship. A client could even ask a server for sampling, reversing the usual direction in which the server requests a model completion from the client. The symmetry would exist at the protocol layer only. The transport layer stays directional: with HTTP, for example, the direction of POST requests still matters.